An operations engineer at a freight-tracking company signs in to the Claude Console as Admin to ask for more throughput. The **Rate limits** page shows only **Contact sales**, and no error explains why.

A missing IAM permission can cause this on Claude Platform on AWS. The **Request higher limits** feature goes through the AWS gateway, where IAM actions govern access, so the Admin role alone is not enough. The IAM principal used for sign-in also needs two actions:

- `aws-external-anthropic:ListAccountRateLimitIncreaseRequests` makes the button visible. Without it, **Contact sales** appears silently in its place.
- `aws-external-anthropic:CreateAccountRateLimitIncreaseRequest` allows sending. Without it, the form displays an error at the moment of sending.

Granting only the first action would let the engineer fill in the whole form and then fail on **Send request**, so he asks his AWS administrator for both, each with `"Resource": "*"`.